An app that refreshes a Zoom access token and later submits the same refresh token again is using an invalid credential. According to the Zoom plugin's oauth skill in Anthropic's knowledge-work-plugins repository, each refresh hands back a replacement refresh token and invalidates the previous one. The app therefore has to store the replacement and must not reuse the old value. Zoom does this on every refresh, and the skill calls the behavior refresh token rotation.